**Share cloud sessions**, found in **Organization settings > Data and privacy** on claude.ai, covers more than its name suggests. Besides Claude Code cloud sessions, it governs Remote Control sessions, which are local Claude Code sessions continued from another device. Organization members need the setting on before they can share either kind by link, and an Owner is the one to ask when it is off.